A product manager has used an AI assistant alone for months, connected to her own accounts. Now she wants three engineers and herself to share one assistant on a long debugging effort, and she asks how it can reach enough systems to help without reaching too many.

Anthropic's article on agent identity frames this as a shift from single-player AI, where one person chats with one assistant, to multiplayer AI, where Claude sits in a shared channel with many people. According to Anthropic, that shift in products like Claude Tag makes long-running, team-based work possible.

The company's answer to her access question is agent identity: Claude uses its own admin-provisioned accounts. Anthropic claims this keeps Claude's tool access "broad enough to be useful, but scoped enough to be secure at enterprise scale." Its setup advice is to start with a baseline profile in a few channels, read the audit trail, then extend access where justified.